`BetaManagedAgentsMultiagentRosterEntryParams` is the type of one entry in a multiagent roster in the Claude Managed Agents beta Sessions API. Four forms are accepted: a plain string holding an agent ID, a versioned agent reference (`BetaManagedAgentsAgentParams`), `self` (`BetaManagedAgentsMultiagentSelfParams`), or an advisor (`BetaManagedAgentsAdvisorParams`).

```
BetaManagedAgentsMultiagentRosterEntryParams =
  string or
  BetaManagedAgentsAgentParams or
  BetaManagedAgentsMultiagentSelfParams or
  BetaManagedAgentsAdvisorParams
```

An advisor is a model that the session's primary thread may consult mid-turn.